Craft, a notes and knowledge-base plugin on the Claude Marketplace, lists 24 tools. Grouped by name, they cover blocks (six tools), Markdown (one), collections (one), collection schemas (three), collection items (four), tasks (four), documents (four) and folders (one). Examples include `blocks_get`, `markdown_add`, `collectionItems_add`, `tasks_update` and `folders_list`.